**Replaying stored conversations across organizations**

A team with two organizations on the Claude API might store a Claude Opus 5.6 conversation from one and replay it through the other. Unless the two are linked, the model's earlier reasoning is dropped by the API. Two remedies exist: route each saved conversation back through its original account, or ask your account team about linking your own organizations. The cause is that Claude Opus 5.6 thinking blocks function only in the producing account or a linked one.